Drafting a helper that sorts incoming bug reports, a support lead gets stuck on the settings at the top of the file. She wants to see real values for the model, the color and the tool list before she picks her own.

Anthropic's create-cowork-plugin skill, in the knowledge-work-plugins repository, includes a template agent named `ticket-analyzer` as part of its `engineering-workflow` example plugin. Its frontmatter, the settings block at the top of the Markdown file, uses these values:

```yaml
model: inherit
color: cyan
tools: ["Read", "Grep"]
```

The model field is set to `inherit`, the color is `cyan`, and the tool list names two tools, `Read` and `Grep`. The `description` field states when the agent applies: "Use this agent when the user needs to analyze tickets, triage incoming issues, or prioritize a backlog." Triage of incoming issues matches her case, so this template is a close starting point.